**Is the final response the only place tool calls live?**

*In my client, one Claude turn used to mean one response, so on `tool_use` I read the calls from whatever came back last. We're adopting Resumable Messages now. Does that logic survive?*

Not as written. Under Resumable Messages (beta), a turn can span several responses, and the earlier ones can contain tool calls as well as the last. Code that inspects only the final response can miss them.

When a response has no `available` token in `stop_details.resumption` and its `stop_reason` is `tool_use`, work in this order:

1. Add that response's `content` to the turn's `assistant` message.
2. Handle client tools with the whole turn in view, including calls from earlier responses.